**Can one request return members with either of two roles, say admins plus billing people?**

Yes. On the Claude API's beta List Users endpoint, `GET /v1/organizations/users`, the `roles[]` query parameter keeps users whose `role` equals one of the values you supply. It is repeatable, and the values are OR'ed together, so a user who matches any one of them is included.

```
GET /v1/organizations/users?roles[]=admin&roles[]=billing
```

That request returns admins and billing users together. The accepted values depend on the organization type, so check yours first. The `admin` and `billing` values above apply to Console and API organizations. Claude Enterprise organizations accept a different set, which includes `owner` and `membership_admin`.